An engineer at a logistics firm is planning an AI agent that checks shipment data and then decides what to look at next. He wonders what shape the query output will take, because the agent has to work with each answer before moving to its next step.

The Claude marketplace listing for the Starburst plugin speaks to this point. It says that the Starburst MCP server, which gives Claude a secure, read-only SQL tool named `readOnlyQuery`, returns "compact, structured results for effective AI agent workflows." By the listing's account, then, the output is kept small and organized, and agent use is its stated purpose.

The same listing adds that the server enforces existing result-size limits, along with existing permissions and timeouts, when it runs analytical queries across Starburst catalogs. The engineer can plan his agent around results that stay within those limits.